**What a tool definition looks like in a streaming call**

*Total newcomer. I want Claude to look up weather while I stream its reply. How do I describe my function to it?*

Add an entry to the `tools` list of the Messages API request. The entry below has a `name`, a `description` of what the tool does, and an `input_schema` that lays out its arguments. In Python:

```python
tools = [
    {
        "name": "get_weather",
        "description": "Get the current weather in a given location",
        "input_schema": {
            "type": "object",
            "properties": {
                "location": {
                    "type": "string",
                    "description": "The city and state, e.g. San Francisco, CA",
                }
            },
            "required": ["location"],
        },
    }
]
```

This declares one required string argument, `location`. Pass the list as `tools=tools` to `client.messages.stream()` in the Anthropic Python SDK.